Sakura Omar runs IT for a hardware team that wants every machine to stay on the plugin versions it already has during a release freeze. Changing each marketplace one at a time would take too long, and developers use several.

Claude Code has a fleet-wide switch for this. In managed settings, the policy that every machine in the organization reads, she sets `DISABLE_AUTOUPDATER` in the `env` block, which turns plugin auto-update off for every marketplace. That variable stops Claude Code's own updates as well:

```json
{
  "env": {
    "DISABLE_AUTOUPDATER": "1"
  }
}
```

Later, if she wants Claude Code itself held still while plugins keep updating, she adds `"FORCE_AUTOUPDATE_PLUGINS": "1"` to that same `env` block. Plugins whose source type is `command` fall outside `DISABLE_AUTOUPDATER`, so her freeze does not reach them.